After a deployment pipeline started behaving differently, Omar suspects that someone changed a federation rule last week. He has been scrolling through chat history to work out who touched it and when.

The Claude API's List Federation Rules endpoint (`GET /v1/organizations/federation_rules`, beta organization API) is a better place to look. In its example response, a rule object includes three timestamps, each paired with an actor ID field. This excerpt shows them with the example's values:

```json
{
  "created_at": "2024-10-30T23:58:27.427722Z",
  "created_by_actor_id": "created_by_actor_id",
  "updated_at": "2024-10-30T23:58:27.427722Z",
  "updated_by_actor_id": "updated_by_actor_id",
  "archived_at": "2019-12-27T18:11:19.117Z",
  "archived_by_actor_id": "archived_by_actor_id"
}
```

Omar checks `updated_at` and `updated_by_actor_id` on the rule in question. If it is missing from the list, he retries with `include_archived=true`, since archived rules are excluded by default. The request requires an `org:admin` OAuth access token; Admin API keys are not accepted.